**Q: How do I check the price and registry entry for Seedance i2v from the QuickDesign CLI?**

The QuickDesign skill's card for `seedance-2.0-i2v` (Seedance 2.0 Image-to-Video) gives two commands for reference:

```bash
quickdesign cost seedance-2.0-i2v -d 12 -r 1080p
quickdesign video models | jq '.data[] | select(.slug=="seedance-2.0-i2v")'
```

The first asks `quickdesign cost` for the model's cost, with the options `-d 12` and `-r 1080p`. The second lists the video models in the registry and pipes the output through `jq`, keeping only the item in `.data[]` whose `slug` equals `seedance-2.0-i2v`. Keep in mind that the skill labels this model niche and uses `seedance-2.0-r2v` as its UGC default.